To learn whether a tool call in a remote session was permitted or declined, read the `type: "control"` blocks that Anthropic's Compliance API returns with the session's messages. Only two event kinds carry an outcome. A `remote_tool_call` request to the user's computer shows `allow` if the server sent it as allowed and `deny` if the session reported a declined call, otherwise null. A `permission_response` shows `allow` or `deny`, with null when the server cannot determine the result. This outcome is stored in `decision`, which stays null on the remaining event kinds.